"Permissions" takes back a custom Claude iOS widget's access to a connected app or Claude (custom widgets are in beta on Pro, Max, and Ultra). Open the widget in Artifacts, tap "···," then "Permissions," and turn off the switch. For a connected app, tap "Pause widget and delete data"; the widget loses its saved data. On the web, open the menu on its title, then "Details," then "Permissions." The widget stops at once on the device in use, and on others at its next attempt to use the app or Claude, or when the Claude app opens. It then says "Update in Claude."